**How coding agents change the load on continuous integration**

Continuous integration (CI) is the automated testing that runs against code changes submitted as pull requests (PRs). In his September 14, 2026 article on scaling test impact analysis at Anthropic, Sachin Malhotra argues that the volume of CI jobs grows exponentially under two forces: a rising average number of agents per engineer, and increasingly sophisticated ways of accelerating PR approval. He calls this the AI exponential, and accounting for it is the first thing he would do differently if he could return to October 2025, when Anthropic's test selection service was already showing strain.

*The size of changes.* Malhotra reports that PRs at Anthropic changed shape over time because Claude, as used there, preferred smaller and more granular ones. The result was more CI jobs in a given day. He offers this preference as one more good reason for a team to avoid running every test against every PR, and Anthropic's service instead selects tests for each change based on past performance and package relevance.

*The rhythm of activity.* Agents at Anthropic push code overnight and on weekends, which raised the lowest level of activity that CI sees. The load did not become even, however. It remained bursty, Malhotra says, because human engineers still drove and approved a significant amount of PRs.

*The planning figure.* Anthropic saw CI jobs increase 25x over a six-month period. Malhotra's advice to other engineering teams uses the same multiple: assume the architecture will be at a 25x load within two quarters. He applies that assumption equally to teams that build their own system and teams that buy one.